**Q: Funny bug: my document now contains the letters "ctrl+s" and nothing got saved. I send all of Claude's keyboard calls to one typing function. What did I miss?**

The computer use toolset, `computer_toolset_20260801`, has separate members for literal text and for key presses. With `type`, enter the string in `text` as written, at the current keyboard focus. With `key`, interpret `text` as a key or a `+`-joined combination, such as `"Return"`, `"ctrl+s"` or `"alt+Tab"`, and press it:

```json
{
  "type": "tool_use",
  "id": "toolu_01Sb4g7TkY9wLu3pX6zM8eQc",
  "name": "key",
  "toolset_name": "computer",
  "input": { "text": "ctrl+s" }
}
```

While you split the handlers, support the optional `repeat` on `key`. It ranges from 1 to 100, defaults to 1, and sets how many times to press.